# Decision guide: turn Claude off, stop managing, or remove a Claude Tag channel

Teams that manage Claude in Slack with Anthropic's Terraform provider have three ways to step back from a channel. All three involve the `anthropic_beta_claude_tag_slack_channel` resource, which calls the Claude Tag API (beta, Claude Enterprise organizations only).

**Claude should be off in the channel.** Keep the resource and set `enabled = false` in `settings`:

```hcl
resource "anthropic_beta_claude_tag_slack_channel" "incidents" {
  slack = {
    workspace_id = "T01ABCD2EFG"
    channel_id   = "C0123456789"
  }

  settings = {
    enabled = false
  }
}
```

Keep any other settings that you still want in that block, because Terraform clears a setting that is left out, apart from the channel's reply mode. Removal is the wrong tool for this goal. Once removed, a channel inherits whether Claude is on, which means Claude can return to it.

**Terraform should stop managing the channel, and the channel should stay.** Replace the resource block with a `removed` block whose `lifecycle` sets `destroy = false`, then run `terraform apply`. This also suits a channel that people will edit by hand from now on, since a managed channel has most outside changes undone at the next apply.

**The channel should leave Claude Tag entirely.** Destroy the resource. Choose this only when you accept losing the channel's settings, sessions, memory and other Claude Tag data for good, whoever set the channel up. The resource carries deletion protection, so the job needs two applies. The first switches protection off, and usually Claude too. The second follows deleting the resource block and destroys the resource.